Comparing two `values.yaml` files for a tailoring shop's fitting-appointment bot, a developer sees a domain line in the staging file and none in production. He is tempted to delete it for consistency.

The line has to stay. Both files configure the Helm chart for MCP tunnels, a research preview on Claude Platform, but staging is provisioned manually. When `setup.enabled` is false, `gateway.config.tunnel_domain` is required, and its value is the tunnel domain recorded from the tunnel's detail page in the Claude Console:

```yaml
setup:
  enabled: false

gateway:
  config:
    tunnel_domain: YOUR_TUNNEL_DOMAIN_HERE
```

The placeholder is replaced with the real domain. Production uses programmatic access, with `setup.enabled` true. In that mode the chart injects the domain from the Secret as a `-tunnel-domain` flag, which explains why the production file has no such key.